An engineer who has followed every deployment step for a Claude Enterprise MCP tunnel may ask who decides whether the running stack is secure enough for the company. The deploying organization decides, and it also makes the adjustments. What the steps for deploying the tunnel chart give you is called a reference deployment, and fitting it to your organization's security requirements is your responsibility.